`token_wo` and `secret_value_wo` are examples of the secret arguments of `anthropic_beta_vault_credential`, a resource in the Anthropic Terraform provider (in beta). They are write-only, meaning Terraform passes the value to the API and never stores it in state or plans. Declare the variable that supplies such an argument with `ephemeral = true`:

```hcl
variable "service_token" {
  ephemeral = true
}
```

The credential's `token_wo` argument can then take its value from this variable.